A manufacturing engineer spots a bore on a customer's print with no allowable variation given anywhere on the drawing. He has seen many similar bores and could guess the usual figure.

The `customer-inquiry-intake` skill in Anthropic's Claude for Manufacturing plugin tells Claude never to infer a tolerance. It rules out three routes: the feature type, what is typical, and the other dimensions on the print. The rule is also enforced. A `specs` entry with no source reference is rejected by the contract, and the downstream quoting skill, `quote-build`, blocks on it. The stated reason is that an unsourced tolerance is an inference, and inferences get priced and then contractually committed to. Applying a general tolerance that is actually printed on the drawing is a separate case, which the skill counts as reading the drawing.